**Screenshot of a broken layout. How do I get it into the Claude Code chat in VS Code?**

Copy the image and paste it straight into the prompt box at the bottom of the chat panel; the Claude Code VS Code extension accepts pasted images as attachments. The second way to add an attachment is through the prompt box's **+** button: click it, then select **Attach file**. If the screenshot is on your clipboard, pasting is the shorter path. If it's already saved as a file, **+** followed by **Attach file** is the one to use.